A graduate student asks Claude for figures on urban tree cover and adds, "cite your sources and flag what you're unsure about." The answer will be dense with statistics. Anthropic's discernment-nudge skill, in the anthropics/skills repository, normally concerns a nudge of 2-3 follow-up questions at the end of such an answer, but here it tells Claude to skip them. When a user has asked it to double-check, cite sources or flag uncertainty, Claude is to do the verifying in the answer, naming the source next to each figure and flagging the shaky ones inline. The user is already in a critical frame, and a nudge on top reads as not having listened. The rule wins even when the answer is full of statistics, studies or estimates that would normally be flagged.